How can a developer tell whether a Claude model accepts the effort parameter? Models that lack support have no value listed for their default effort. A listed value, such as `medium` for Claude Opus 5.6 or `high` for Claude Fable 5.2, is the level that applies on the Claude API when a request leaves effort unset. The definition refers specifically to the parameter's default on the Claude API.